**Check the actor type before reading a learner's ID**

Joining Claude Academy enrollments to the results of the Admin API's List members call works through the user ID, such as `user_01J3K4L5M6N7P8`, which both return. The email address, such as `sam@example.com`, is the verified one and is `null` for members without any. Neither `user_id` nor `email_address` is present on every possible kind of actor, because Anthropic can add types beyond the one for members. Read them from an enrollment's `actor` object when its `type` is `user_actor`.